A developer at a language-learning app has a script that saves her team's findings about flagged conversations, and it names each upload after the message's `msg_` ID. In Enterprise Frontier Safeguards (beta) on Claude Platform, that name makes the file invalid.

Anthropic's request to investigate a set of messages is a Safety Case, and a response file is how a team answers one without the Safety Cases API. The file takes its name from the case's `id`, which starts with `rvc_`, and its `case_id` field repeats that same ID. The path depends on the storage provider:

```text
Amazon S3:
review-responses/rvc_01Hq3Zt8KpWv5NcR2yLbXs7D.json

Google Cloud Storage:
<organization ID>/review-responses/rvc_01Hq3Zt8KpWv5NcR2yLbXs7D.json
```

Either file contains `"case_id": "rvc_01Hq3Zt8KpWv5NcR2yLbXs7D"`. Message IDs belong in the `item_id` of the optional `verdicts` entries, so her script should read `id` from the Safety Case file for both the name and the field.